The `data/` directory of a Docker Compose MCP tunnel install in Claude Enterprise holds the stored certificate authority (CA) at `data/ca.crt` and the server certificate at `data/tls.crt`. Before switching to a CA that setup added, verify one against the other with OpenSSL 3, from the deployment directory on the first host:

```bash
sudo openssl verify -no-CApath -no-CAstore -CAfile data/ca.crt data/tls.crt
```

Proceed only if it prints `OK`. Any other output means that you revoke nothing.